# An approval prompt reappears on an allowed tool

A Claude Desktop on 3P user may be asked to approve a plugin MCP server's tool despite its `"allow"` setting, and the prompt can keep showing until the app is restarted. One cause is a recent administrator change to a tool's policy or to the plugin server lists, which decide which plugin servers sessions connect to, made through a bootstrap server or the Enterprise Admin Console.